Amazon Bedrock Model Distillation, the service that transfers knowledge from Claude 3.5 Sonnet to Claude 3 Haiku, applies different data synthesis methods automatically when producing synthetic training data. Anthropic's December 3, 2024 announcement described these methods as ranging from generating similar prompts to creating new high-quality responses based on the example prompt-response pairs that the customer provides.